**When the organization is what blocks Claude Code**

Access to Claude Code can be cut off at the organization level, and Claude Code reports that as an authentication error. A disabled organization produces `This organization has been disabled` or `Your ANTHROPIC_API_KEY belongs to a disabled organization`. With API keys switched off, the text is `Your organization has disabled API key authentication`. With subscription access switched off, it is `Your organization has disabled Claude subscription access`. If the product itself is turned off, the message reads `Claude Code has been disabled for your organization`.